# Decision Guide: Reviewing docket-watcher Output

This guide is for an attorney reviewing results from `docket-watcher`, the court-docket monitoring Managed Agent template in Anthropic's anthropics/claude-for-legal repository. Each case follows a warning in the template's README.

**A deadline is low-confidence or carries a verification callout.** Every deadline has `confidence` and `needs_verification` fields. The report sets low-confidence entries apart and stamps a callout on anything not derived from an unambiguous federal rule. Review all of these, and treat that review as the minimum, not the ceiling.

**A deadline carries no callout.** It is still a lead and not a calendar entry. The agent only recommends. A licensed attorney checks the date against the controlling local rule, standing order and case management order before docketing it, since a missed court deadline has malpractice consequences.

**A confident deadline appears for an obscure court.** Treat the jurisdiction-rule table as stale until proven otherwise. For a court that the table does not cover, the deadline mapper must output `confidence: low` and `needs_verification: true`, never a silent default.

**A deadline depends on a filing label.** Read the filing and do not trust the label. Classification is heuristic, and an error can select the wrong deadline rule. The README's examples are an administrative motion read as a dispositive motion and a stipulation read as a discovery dispute.

**The report says "no new filings."** That describes the feed and not the case. Clerks docket late, and minute entries sometimes arrive days after the event, so a quiet docket is not a clean docket.